**Can Claude Code show results as a web page instead of terminal text?**

*My session produced output that's painful to read in a terminal, and I'd love to show it to a teammate too. Is there something better than screenshots?*

Yes, an artifact. In Claude Code, an artifact is a live, interactive web page published from your session to a private URL on claude.ai. It lets you look at the output visually, or share it, instead of reading terminal text.

The page isn't frozen at its first version: when the session republishes, it updates in place. As for showing your teammate, the sharing options available to you depend on your plan, so check what your plan offers before counting on a particular way of sharing.